# How to Prepare for a Review Meeting With Claude

This walkthrough gathers material from Slack, Outlook and the browser, then turns it into slides. Each step uses the Claude tool that runs in that place.

1. **Collect the team discussion with Claude Tag.** Claude Tag is Claude inside Slack. Tag Claude and ask it to pull together the relevant conversations and shared documents from your workspace. Have it summarize any long thread or break down a tangled discussion. If an unfamiliar technical concept, industry trend or piece of company information comes up, ask about it on the spot.

2. **Condense the email with Claude for Outlook.** In this inbox sidebar, ask for the long email chain about the project as a summary or a list of next steps. When a message needs answering beforehand, let Claude draft the reply using related threads and your calendar as context. The same sidebar helps you triage the rest of your mail.

3. **Gather account details with Claude in Chrome.** With this extension's sidebar open in Google Chrome, visit the CRM, dashboards and internal tools that hold the figures. It maintains context from tab to tab, which makes it a good fit for this kind of collection.

4. **Draft the deck with Claude for PowerPoint.** Write up your notes, then give them to the PowerPoint sidebar for a first-draft deck. Your template and brand styling are preserved.

5. **Polish the slides.** Ask Claude for PowerPoint to shorten bullets, adjust tone for the audience, add speaker notes, split a crowded slide or merge two that overlap. Request consistent titles, bullet styles and layouts, and ask which chart type best makes each point.